A dependency-upgrade bot runs on Claude Managed Agents with Claude Opus 5.5. Its maintainer wants a moderate workload for routine runs and a harder push for one difficult upgrade, and is looking for the `output_config.effort` field familiar from the Messages API. Managed Agents places the control elsewhere. Effort, the level that determines how many tokens Claude spends, is always on, and it is set as `effort` on the agent's model object. It can also be set in a session's model override, which suits the difficult upgrade. Leaving it out does not turn effort off: a default level applies. For some models that default differs from the Messages API default, so the maintainer should write the level down on the model object and not assume that the two products match.